A nightly script at a publishing house runs Claude Code non-interactively, and the add-on it relies on has silently stopped doing anything. Kofi, who maintains the script, sees no error on screen.

The company set `allowManagedModsOnly`, an option of Claude Code's built-in `sec-default` plugin that lets only the organization's mods and built-in ones load. When it keeps a mod out, the debug log has a line naming the option:

```
mods are limited to your organization's by policy (allowManagedModsOnly); <plugin> was not loaded
```

The CLI's own line names the plugin instead: `hooks module left out by cc-plugin-sec-default`. It appears in `/plugin`, and on screen where the session hot-reloads the mod's folder or the mod was running.

Kofi's script is a plain `-p` run, which has both lines in the debug log alone. The mod is still not loaded, so the debug log is where he confirms the cause.